**`CoordinateTarget` and `RefTarget`**

`CoordinateTarget` is one shape of the `target` object in Claude's browser use tool (`browser_toolset_20260801`), and `RefTarget` is the other. The first has `"type": "coordinate"` plus integer `x` and `y` measured in viewport pixels. The second has `"type": "ref"` plus a `ref` string identifying an element that `read_page` or `find` returned. Member tools that act on a location receive one of them:

```json
{ "type": "coordinate", "x": 320, "y": 180 }
```

```json
{ "type": "ref", "ref": "ref_2" }
```